**Hi! I pasted a whole novel into one request and got a 400 saying `prompt is too long`. I figured "too big" would be 413. Did I break my JSON?**

Your JSON isn't what this message is about. On the Claude API, input that exceeds the model's context window (the amount of input the model can take in) is reported as a 400 `invalid_request_error` with the message `prompt is too long`. The 413 `request_too_large` error covers something else: a request body over the maximum size, or image data that is too large. Since many unrelated problems also use 400, check the message text to identify context overflow. Retrying the same request won't work, so send less input.